On macOS, `aws sso login` could fail when Claude Desktop was opened from Finder and the AWS CLI was missing from the default search path. Version v1.13576.0, released 2026-06-16, addressed this for third-party (3P) deployments by letting administrators state the CLI's absolute path in managed configuration. That path goes in the `inferenceBedrockAwsCliPath` key.